A customer with committed Anthropic spend can direct a portion of it toward Claude-powered software made by other companies. Sellers that Anthropic named as examples on September 23, 2026 were CrowdStrike, Cursor, Harvey, Legora, Lovable and Snowflake. These purchases fall under the agents and products category, one of three categories of listings in the Claude Marketplace.